**Q: New to this. Where do I actually accept the EFS terms, and is there a second agreement for our customers?**

Go to the Verification Portal at portal.anthropic.com and find the **Enterprise Frontier Safeguards** card under **Programs**. If you haven't already, accept the current terms on that card. Those Enterprise Frontier Safeguards (EFS) terms cover your company's own use of EFS as well as your customers' use. Any other terms card that you see in the portal belongs to separate terms. After accepting, keep following the EFS card's setup steps until they send you to the Claude Console, where the Claude Platform setup continues with checking your access.